**What `⏵⏵ accept edits on` means**

If Claude Code is writing and creating files in your working directory without stopping for approval, check the status bar. The text `⏵⏵ accept edits on` tells you that the session is in the `acceptEdits` permission mode. For sessions on your own computer, that mode removes the prompt for file creation and file edits inside the working directory, though a protected path is one case where a write may still need your approval. A cloud session has different rules for the mode of the same name.